**Q: Two auth options for the MCP tunnel stack. Which one should I choose, and what does it cost me in setup?**

Programmatic access is the recommended way for the stack of an MCP tunnel on Claude Platform (research preview) to authenticate to the Tunnels API. You configure Workload Identity Federation when you create the tunnel. After that the stack works automatically: it mints short-lived API tokens from your identity provider, fetches the tunnel token, and generates and registers a CA certificate.

Setup needs three things: permission to manage federation rules, a registered OIDC issuer, and a federation rule carrying this scope:

```
workspace:manage_tunnels
```

The other option, manual authentication, has you supply static credentials yourself.